**Once I've stopped recording in Claude Code, I figure it's too late to back out of the dictation. True?**

There is still a window. After a voice recording finishes, its transcript may still be processing, and at the Claude Code prompt both `Esc` and `Ctrl+C` cancel the dictation during that time, just as they do while the microphone is live.

Canceling ordinarily discards the transcript and restores the prompt to what it held before recording started. That restore does not override your own changes, though. If you edited the prompt or submitted it while recording or processing was under way, Claude Code leaves it as you left it. Note also that these keys cancel a dictation when no panel, question, or permission prompt is open.